A quality team grades customer-support transcripts automatically and wants repeatable scores. Years ago an engineer hard-coded randomness settings into a shared request wrapper. With the grader now pointed at Claude Fable 5.2 (`claude-fable-5-2`), some jobs fail with a 400 error before any grading happens.

Those settings are the sampling parameters `temperature`, `top_p`, and `top_k`. For Claude Fable 5.2, all three should be left out of the request, since certain values of them cause a 400 error.

Tuning the numbers by trial and error is the wrong repair. The engineer edits the wrapper so that none of the three fields is sent when the model is `claude-fable-5-2`. It is worth checking config files and default arguments as well, because a wrapper may add `temperature`, `top_p`, or `top_k` even when the calling code never mentions them.